**Forcing account access for an EFS setup file**

Forcing account access is a Google Cloud procedure you can use when `constraints/iam.allowedPolicyMemberDomains` applies to the project holding an Enterprise Frontier Safeguards (EFS, beta) customer-owned bucket. Take the constraint off the project, apply the setup file, then restore the constraint. Any later apply that adds or replaces a grant requires the same sequence again. The other choice is to enforce `constraints/iam.managed.allowedPolicyMembers` on the project, listing your own organization and the required accounts, and then override the domains constraint.